`thinking-display-titles-2026-12-01` is the beta header for thinking titles, which let an application show a short status line while Claude thinks. A HIPAA-enabled organization cannot use it. When such an organization sends a request with this header, the request returns a 400 error, because thinking titles aren't HIPAA eligible. Thinking itself, on `/v1/messages` with `thinking`, is HIPAA eligible.

```text
thinking-display-titles-2026-12-01
```